During code review on GitLab, Diego often writes a comment explaining a fix, then retypes the same explanation into an AI tool along with pasted snippets from the repository. He wants the comment itself to start the work.

Claude Code for GitLab CI/CD, currently in beta, is event-driven. GitLab listens for the triggers that the team chooses, for example a comment mentioning `@claude` in an issue, a merge request (MR) or a review thread. When a trigger fires, the job collects context from the thread and the repository, builds prompts from that input, and runs Claude Code.

Diego's comment could read:

```text
@claude fix the TypeError in the user dashboard component
```

Mention-driven triggers are an optional part of setup. They rely on a project webhook for "Comments (notes)" and a listener that calls the pipeline trigger API.